"What does the environment where the agent runs its tools add?" asks a developer costing a slide-deck checker that verifies charts against their captions on Claude Managed Agents. Her spreadsheet has a padded guess in that row.

The environment is the sandbox, and Anthropic has one relevant measurement. It ran Chartography, Surge AI's 100-question chart-reading benchmark, on Claude Managed Agents with the standard cloud sandbox. The reported per-chart costs, such as $0.16 USD for Claude Opus 5 at `low` effort, exclude sandbox time. In the August 2026 runs, sandbox time added under 1% to the cost. She should therefore read those per-chart figures as leaving the sandbox out, and keep it as its own small line. The under-1% figure describes those August chart-reading runs only, so her own usage should confirm it for the slide-deck workload.